**The 30-second limit on Claude Code inbox socket connections**

A Claude Code session's inbox socket, the endpoint that accepts cross-session messages and posts from scripts or hooks, doesn't wait indefinitely. Claude Code closes any connection that hasn't sent a complete line within 30 seconds. A script should therefore connect only once its message is ready. When the message depends on a slow command, capture that command's output first, then open the connection and send it.